`when !closed.Contains(call.ID)` keeps a C# loop from acting on a custom tool call that was answered before it appeared in a Claude Managed Agents (beta) stream. That order is possible: the server's result can be delivered ahead of the call. `closed` is a `HashSet<string>` that gains an ID on every `BetaManagedAgentsUserCustomToolResultEvent`. The same handler deletes that ID from `approved`, the dictionary of allowed calls awaiting execution, so the tool isn't run from there either.

```csharp
case BetaManagedAgentsAgentCustomToolUseEvent call when !closed.Contains(call.ID):
    // handle the call by its permission
    break;
case BetaManagedAgentsUserCustomToolResultEvent result:
    approved.Remove(result.CustomToolUseID);
    closed.Add(result.CustomToolUseID);
    break;
```